**Worked example: continuing a changes scan from another folder**

Suppose a user of the Claude Security plugin for Claude Code ran a scan whose `Workflow` call had a `mode` other than `scan`, and the scan stopped. The call's `args` and Run ID are still visible, but the session's working folder is no longer the call's `scanRoot`, the scan's root folder. The user types `/claude-security continue the scan`, and Claude follows the plugin's `continue-scan.md` recipe.

1. `scan-meta.json` in the run directory records a `revision.commit`, so Claude checks HEAD with `GIT_TERMINAL_PROMPT=0 git rev-parse HEAD`. Because `pwd` does not print `scanRoot`, it adds `-C '<scanRoot>'` so that git reads the same settings as the script that recorded the commit. Claude Code may ask the user to approve this. The commits match.
2. The mode is not `scan`, so Claude rereads `scan-changes.md`; a `scan` mode would have meant `scan-codebase.md`. That file's wait, `save_result.py` step, Delivery and delivery message govern the rest. Had the result already arrived, Claude would go straight to `save_result.py` with no new call.
3. The stop notice did not say that safeguards stopped an agent. If it had, Claude would make no call and would end as the recipe's "No way on" part directs.
4. Claude makes the call again with the same `name` and `args`, adding:

```
resumeFromRunId: "<its Run ID>"
gitFromCwd: false
```

The second value is passed because the mode is not `scan` and the working folder differs from `scanRoot`; without it, the agents' plain git would read another folder.

5. Even if a notice offers a `scriptPath`, Claude leaves it out, since it would run the session's copy of the script in place of the plugin's own.
6. When the result arrives, Claude's delivery message states that the duration includes any time the scan sat stopped.